**Q: We run payroll more than once a month through QuickBooks Payroll. One connector call gives month-end-prep every run for the month, right?**

No, the call covers only the latest run. For QuickBooks Payroll, the payroll cross-check in Anthropic's month-end-prep skill (Small Business plugin) uses `qbo_payroll_get_company_last_payroll_run`, and it uses that call for the most recent run. Earlier runs in the month come from the payroll summary export.

A business with several runs in the month being closed therefore draws on both the call and the export. The skill also attaches a note to this QuickBooks Payroll method: "Confirm before the first close."